Menus from a food-truck planning app are generated in runs with per-city tweaks. The Go backend logs what it sent, but support staff keep asking what each run really used once inherited settings are counted, and which saved agent it came from.

The create response in Claude Managed Agents (beta) answers both questions. When a session is created with `agent_with_overrides`, which changes an agent's configuration for that session only, the returned `agent` object (`Agent` in C# and Go) shows the configuration after the overrides are applied. Its `id` and `version` (`ID` and `Version` in C# and Go) still identify the base agent and version, so the session can be traced back.

The equivalent reads in Python, where `session` is the result of `client.beta.sessions.create(...)`:

```python
print(session.agent.model.id)
print(session.agent.system)
print(session.agent.id, session.agent.version)
```